**Q: Out of curiosity, could someone have written a script or made a pile of throwaway email accounts to pad their entries in the Claude 4 Invite Sweepstakes?**

The rules of Anthropic's 2025 Claude 4 Invite Sweepstakes forbade both approaches. Any robotic, automatic, programmed or similar entry method voided all of the person's entries and got them disqualified. Entering more times than permitted carried the same penalty, and the limit was 100 entries per user. Entrants were also barred from using multiple email addresses, identities or devices to enter more times than allowed in an attempt to get around the rules. A valid entry required a unique person who created a first-time Claude.ai account through the referral link and sent Claude a message.